**Questions and answers: sign-in, proxies and organization settings in Claude Code**

*Why does Claude Code tell me to `set your own sign-in in your shell or ~/.claude/settings.json`?*

Some variables placed in `env` are ignored by Claude Code, and this message is tied to them. Put your sign-in in your shell or in `~/.claude/settings.json` instead.

*Can my organization decide which API providers I use?*

Yes, through managed settings, which are the settings that an organization applies to Claude Code. You may see `Your organization's managed settings allow Claude Code to use: <providers>`, followed by the permitted list. The strictest form is `Your organization's managed settings allow Claude Code to use no API provider at all`.

*What if none of my sign-ins fit those limits?*

The `allowedProviders` setting can produce that outcome. Claude Code reports it as `Your organization's managed settings (allowedProviders) leave no sign-in you can use here`.

*I set `ALL_PROXY`. Does Claude Code fetch my organization's settings through it?*

No. That variable plays no part in loading them, as the message `Claude Code does not use ALL_PROXY to load your organization's settings` states.

*What happens when managed settings aren't approved?*

Claude Code quits and leaves them unapplied. The line it prints is `Managed settings were not approved; exiting without applying them.`

*Do these answers depend on where I run Claude Code?*

They cover the CLI, the Desktop app and cloud sessions, since each of them wraps the same Claude Code CLI.